**Permanently switching off a Claude API key**

When an API key should never work again, for example a developer key left over from a finished project, the Claude API offers a permanent off switch. The action is one-way: after it goes through, it cannot be reversed. The beta organization endpoint that does this is Revoke API Key, reached by sending a POST request to `/v1/organizations/api_keys/{api_key_id}/revoke` with the key's ID filled in.